Invoices, cards, credit and recipients in a Mercury account each have matching tools when that account is connected to Claude. For invoices there are listInvoices and getInvoice; for cards and credit, listCards, getCard, getAccountCards and listCredit; and for recipients, getRecipients and getRecipient. These eight tools come with the Mercury plugin, which is listed in the Claude marketplace.